**New features stacked on a broken base**

A ferry-ticketing site is being built by Claude over many context windows, each one starting empty. The developer sees a pattern after resets: new code lands on top of a checkout flow that was already failing, and a file occasionally turns up outside the project folder.

For current Claude models, including Claude 4.6 and later models and Claude Haiku 4.5, Anthropic advises being prescriptive about how a fresh context window should start. Three instructions set the location, recover the state, and confirm the basics work:

```text
Call pwd; you can only read and write files in this directory.
Review progress.txt, tests.json, and the git logs.
Manually run through a fundamental integration test before moving on to implementing new features.
```

Here `progress.txt` holds freeform progress notes and `tests.json` tracks tests in a structured format. On the ferry site, the integration test would be a purchase from search to ticket.